The guideline-generation skill in the Brand Voice plugin, made by Tribe AI for Claude Cowork, begins by determining what brand materials the user has provided. If none are available, it directs Claude to take three steps: check whether a discovery report exists from a previous `/brand-voice:discover-brand` run, check `.claude/brand-voice.local.md` for known brand material locations, and suggest running `/brand-voice:discover-brand` first.